**Q: In the Canopy spec from Anthropic's re:Invent 2025 coding agent demo, I gather the root package.json has to list the workspaces or the shared import breaks. Right?**

Yes. The Canopy build plan, in the archived `riv2025-long-horizon-coding-agent-demo` repository, says the root `package.json` must define workspaces so that `@canopy/shared`, the package holding the API contract, resolves correctly when `frontend/` and `backend/` import it. The plan gives this example:

```json
{
  "name": "canopy",
  "private": true,
  "workspaces": ["shared", "backend", "frontend", "infrastructure", "e2e"]
}
```

On the consuming side, the `package.json` files in `backend/` and `frontend/` each declare the dependency `"@canopy/shared": "workspace:*"`.